**Load thresholds in the MCP Inspector CLI**

`--load-max-error-rate`, `--load-max-p50`, `--load-max-p95`, `--load-max-p99` and `--load-min-throughput` set limits on a load test, which the Model Context Protocol (MCP) Inspector CLI runs with `--load`. The CLI prints the run's summary first and then exits `10` if the run breached a limit. `--load-baseline` combined with `--load-max-regression` has the same effect for a run that is worse than a saved one. Here `<server>` is a placeholder for the server target and its flags:

```bash
mcp-inspector --cli <server> --method tools/call --tool-name get_weather --load --load-requests 200 --load-max-p99 500
```